**Questions and answers: building a first bot with the Zoom Windows Meeting SDK**

These answers follow the SDK architecture guide in the Zoom plugin of the GitHub repository anthropics/knowledge-work-plugins.

*Is there a standard order of work for a new feature?*
The guide offers what it calls a "universal recipe" of six steps. A developer finds the header file, identifies the interfaces in it, implements the event listener (the class that receives callbacks), gets the controller (the object that operates the feature), registers the listener and uses the controller, and finally tests incrementally.

*What does incremental testing mean here?*
It has three stages. The first version of the feature contains event logging only. The developer then verifies that events fire correctly. Action methods, the controller calls that change state, are added after that, one at a time.

*What does a small finished bot look like?*
The guide's Mute Bot mutes itself when it joins and auto-accepts the host's unmute requests. Its `SetupMuteBot()` function fetches the audio controller and returns if the pointer is null. Otherwise it registers the bot's listener class, joins VoIP audio and mutes the bot:

```cpp
audioCtrl->SetEvent(new MuteBotAudioListener(audioCtrl));
audioCtrl->JoinVoip();
audioCtrl->MuteAudio(0, true);
```

*Must the controller pointer be passed to every function that needs it?*
No. Every controller is a singleton accessed through `meetingService`. Two calls to `meetingService->GetMeetingAudioController()` return the same pointer, so another function in the bot can call the getter again and work with the very instance that `SetupMuteBot()` used.